To vary effort by message on Anthropic's Google Cloud platform, first confirm that the model is on the supported list. For Claude Models on Google Cloud (Anthropic managed), it holds Claude Fable 5.2, Claude Mythos 5.2, Claude Fable 5.1, Claude Mythos 5.1, Claude Opus 5.6, Claude Opus 5.5, Claude Opus 5, Claude Sonnet 5.6, Claude Sonnet 5.5 and Claude Haiku 5.5. With any of those ten, a system message carries `effort` inside its `output_config`. The feature is called per-message effort and is in beta.